Claude Docs lets a finance team share and edit a draft directly in Claude. When Claude writes variance commentary (the explanation of why actual results differ from budget) as a doc, the people finishing that commentary can work on it together in the same place it was drafted. A new doc starts out closed to everyone except its creator. Colleagues can open it only after the creator shares it with them.